Good at or above 75% and poor below 60% are the default cut-offs that colour the floor view in the Claude for Manufacturing plugin's morning report. The report uses them whenever the plant's config profile does not supply its own, and in that case it says the figures are not confirmed. A plant can set the colours for all sites through a shared value, or for a single site through an override, by adding the optional `OEE thresholds` line, which also records who confirmed it and the date.